# How to list compliance review notices on Claude Platform on AWS with curl

This procedure calls List Review Notices (`GET /v1/compliance/review/notices`), the beta Claude API endpoint that returns Anthropic's compliance review notices to organizations, through Claude Platform on AWS.

1. Set five shell variables: `AWS_REGION`, `AWS_ACCESS_KEY_ID`, `AWS_SECRET_ACCESS_KEY`, `AWS_SESSION_TOKEN` and `ANTHROPIC_AWS_WORKSPACE_ID`.
2. Have curl sign the request with AWS SigV4, the AWS request-signing scheme. The option is `--aws-sigv4`, and its value is `"aws:amz:$AWS_REGION:aws-external-anthropic"`. Signing takes the place of the `Authorization: Bearer $ANTHROPIC_API_KEY` header that the `api.anthropic.com` version of this call uses.
3. Hand curl the key pair with `--user`, writing the access key ID, a colon, and then the secret access key.
4. Add the session token as its own header, named `x-amz-security-token`.
5. Name the workspace in the `anthropic-workspace-id` header.

Put together, the command is:

```bash
curl https://aws-external-anthropic.$AWS_REGION.api.aws/v1/compliance/review/notices \
    -H 'anthropic-version: 2026-10-21' \
    --aws-sigv4 "aws:amz:$AWS_REGION:aws-external-anthropic" \
    --user "$AWS_ACCESS_KEY_ID:$AWS_SECRET_ACCESS_KEY" \
    -H "x-amz-security-token: $AWS_SESSION_TOKEN" \
    -H "anthropic-workspace-id: $ANTHROPIC_AWS_WORKSPACE_ID"
```

A successful response holds a `data` array of notices and a `next_page` cursor, which is null on the last page. Because the command sends no query parameters, the defaults apply: 20 notices per page, newest first.